Leila's Python assistant for a school's sports department has many small functions, for fixtures, pitch bookings, and bus times. Any of them can throw an error, and she wants one place that catches it so the conversation continues.

For tool use in the Messages API, she can wrap the handler call and turn any exception into an error result for Claude:

```python
result = {"type": "tool_result", "tool_use_id": call.id}
try:
    result["content"] = HANDLERS[call.name](**call.input)
except Exception as exc:
    result["content"] = f"{call.name} failed: {exc}"
    result["is_error"] = True
```

`call` is one `tool_use` block, Claude's request for a tool. `HANDLERS` is a dict from tool names to the Python functions that do each tool's work, and each function returns a string. The error message should say what went wrong and what Claude should try next.